A developer who wanted to test a telemetry destination through the Anthropic TypeScript SDK got an endpoint for it on 2026-10-14, the day the Admin API's telemetry destinations themselves reached the SDK. Both came in version 0.134.0. That release also gave spend limit lists a new error, `organization_type_not_supported`, and gave Managed Agents agents a new addition named `execution_identity`.